**Q: How strict is the datapack-builder skill about getting numbers right?**

It sets a data accuracy standard labelled "Zero Tolerance for Errors." The skill, from Anthropic's Investment Banking plugin, tells Claude to trace every number back to its source document with a page reference and to cross-check subtotals and totals for internal consistency. It also calls for two checks across the financial statements: verifying that the balance sheet balances (Assets = Liabilities + Equity) and confirming that cash flow ties to the changes in the balance sheet. Data accuracy is one of the skill's critical success factors, the standards every data pack must meet, and it states that "Failure on any point makes the deliverable unusable."